**Staring at `sessions.create` and unsure what feeds it.** My GitHub agent was created fine with the Python SDK for Claude Managed Agents. Which pieces does the session call take?

A GitHub task passes four arguments to `client.beta.sessions.create`. `agent` is the `agent.id` returned by `client.beta.agents.create`. `environment_id` names the environment, the reusable container template that every session requires. `vault_ids` is a list of vaults, here the one containing the GitHub MCP OAuth credential. `resources` is a list holding the repository to mount.

```python
import os

session = client.beta.sessions.create(
    agent=agent.id,
    environment_id=env_id,
    vault_ids=[vault_id],
    resources=[{
        "type": "github_repository",
        "url": "https://github.com/owner/repo",
        "authorization_token": os.environ["GITHUB_TOKEN"],
        "checkout": {"type": "branch", "name": "main"},
    }],
)
```

Note the brackets: `vault_ids` and `resources` stay lists even with one item each.